A form-filling rule at a dental-supply wholesaler says to skip anything the screen doesn't demand. The developer configuring an internal inventory Q&A bot should break that rule for one field.

When you turn on Enterprise Frontier Safeguards (EFS, in beta) for a Claude Platform on AWS workspace, the Claude Console may mark **Safety Case and Transcript storage** as optional. EFS requires a bucket there regardless. This setting decides where Anthropic sends Transcripts and Safety Cases for your team to read.

Leaving it blank might make the save fail, or might leave Anthropic Human Review on, which is review of prompts and responses by a small, specialized team at Anthropic. So select your bucket there as well as under **Sealed Safety Data storage**. Should the setting be missing from the Data retention page entirely, contact your Anthropic account team before saving.